SEO Optimize Listing for Etsy is a plugin in the Claude marketplace for Etsy sellers. It optimizes an Etsy listing for search in four ways: it checks the listing's SEO (search engine optimization), writes a clear title and 13 tags from keyword data, improves the description, and sets the right category and attributes.